An architecture practice runs an agent that reviews drawings, and its operations engineer is writing the recovery plan. The nightly database dump is the only item on the list, since he believes it captures everything that users have uploaded.

It leaves the drawings out. On a self-hosted Claude Managed Agents server, the Files API (in preview) keeps each file's contents in the file store, the bucket or directory that the operator provides. A database backup doesn't include those contents, so restoring the database alone wouldn't bring the drawings back.

Encryption is also left to the operator, because the server doesn't encrypt file contents. The engineer therefore adds two tasks to his plan: back up the bucket or directory in addition to the database, and encrypt the store himself.